Retyping a cleaned-up version as a fresh message leaves the blocked original in the chat, and the whole conversation is sent with every request. A claude.ai user on the web, Claude Desktop or mobile should instead change the refused message itself or one before it, or open a new chat. When editing on the web or in Claude Desktop, attached files go out again unless removed. These steps apply after a denial from Inference hooks, the Claude Enterprise feature that checks prompts with the organization's AI security server.